Reading a message's sender, subject and text inside the Claude Agent SDK email-agent demo (anthropics/claude-agent-sdk-demos) means using `email.from`, `email.subject` and `email.body`, with `email.messageId` identifying the message for actions such as labeling. The Finance Email Labeler, kept at `agent/custom_scripts/listeners/finance-email-labeler.ts`, uses all four. The `email` value arrives as the first argument of the entry point that a TypeScript listener exports:

```typescript
export async function handler(email: Email, context: ListenerContext)
```